**Posting correctness bugs as inline GitHub PR comments from Claude Code**

Reporting correctness bugs, at an effort level such as `high` that the user picks, became the job of one Claude Code command in release 2.1.147. Adding the `--comment` flag turns its findings into inline comments on a GitHub pull request. That release dropped the cleanup-and-fix behavior the command had under its earlier name, `/simplify`, and renamed it `/code-review`.